**Q: Midway through a Claude Code conversation I used `/cd` to move to a different directory. Where do I look for that conversation tomorrow, the old folder or the new one?**

Look in the new one. Claude Code stores sessions per project directory, and moving a session with `/cd` relocates it to the new directory's project storage. Afterward the session appears in that directory's session picker, so run `claude --resume` from the directory you moved to.

If you're somewhere else, press `Ctrl+A` in the picker to widen the list to every project on this machine. You can also run `claude --resume <session-id>` from any directory, which works for sessions that moved with `/cd`.